An operations manager at a payer has lost saved work to careless software before. She also knows that providers sometimes skip optional attachments such as specialist consults, and she wants to learn how a new tool treats both situations.

The prior-auth-review-skill in Anthropic's anthropics/healthcare repository sets implementation requirements for them. Claude must never overwrite waypoint files, the saved `assessment.json` and `decision.json` outputs, without asking for confirmation or backing them up. It must also check that those files have the expected structure before proceeding.

When optional data is missing, the skill calls for graceful degradation: Claude continues with the available data and notes the limitations. During operations such as MCP connector queries and data analysis, Claude shows progress indicators so that users can see what is happening.